# Troubleshooting: Removed Content Is Still in the Claude-3p Folder

**Symptom.** A user of Claude Desktop on third-party (3P) removed a slide, a paragraph of a skill, or a task, yet a search of the app's application-data directory (the `Claude-3p` folder) still finds the old text.

**Cause.** Several folders keep earlier saves, earlier versions, or unsent messages. Match the location of the hit to the entries below.

**Hit in `typed-artifacts/`.** This folder holds designs and slide decks, the comments on them, and the design systems that users added on the computer. The files of up to 20 of the newest saves of each design or deck remain, so they can contain material that was later taken out. Claude Desktop 20.10192.0 or later does the same for each design system.

**Hit in `local-agent-mode-sessions/skills-plugin/`.** Skills that the user created or uploaded are stored here. With version 20.10192.0 or later, up to 20 earlier versions of each skill sit alongside them and can include content that the user has since removed.

**Hit in `local-agent-mode-sessions/.../cowork_plugins/`.** Besides the user-installed and org-provisioned plugins, version 20.10192.0 or later keeps up to 20 earlier versions of each plugin that the user uploaded.

**Hit in `Local Storage/` or `IndexedDB/`.** A Claude tab message that failed to send, or that Claude hadn't read when the app quit, can leave its text and file paths in `Local Storage/`. In version 20.3155.0 or later, its pictures can be in `IndexedDB/`. They stay until the user sends or discards the message, for about a week at most. In version 20.10192.0 or later the limit is 37 days, and in some cases the message outlasts the deleted task.